The shortcut is tempting: the eval for a Claude-powered poetry-feedback tool wrote all its transcripts into one folder, so the developer plans to pass that folder to the subagent that suggests fixes.

That would expose held-out cases. In eval hill-climbing the runner writes a trace for every case, test cases included, so the analyzer subagent must never be handed the whole `traces/` directory. It receives a list of exact paths in this form:

```
vN/traces/<id>_rep<k>.json
```

Only paths whose `<id>` appears in `_state.json.train_ids` go on the list, since those IDs mark the train split, the cases whose transcripts may be read. Copying those files into a scratch directory works too. The analyzer is also told not to read anything else under `traces/`. The test set stays unopened, so its score can pick the winning round and serve as the headline.